Higher customer ratings than the previous tax season's non-Claude experiences: that was the outcome Anthropic reported on October 30, 2025 for a Claude-powered AI financial assistant producing tax explanations for millions of customers. The assistant was built by Intuit TurboTax, which Anthropic used as a customer service example in "Building AI agents for financial services".